The Nevis MCP connector, which links Claude to the Nevis wealth management platform, lists 21 tools, and every name begins with the prefix `nevis_`. They cover five areas: clients, notes, tasks, comments and users. Users are the smallest group, with two tools:

```
nevis_get_current_user
nevis_list_users
```

By their names, the first gets the current user and the second lists users.